**Q: While reviewing auth code in anthropic-cli I spotted `ant auth print-credentials` writing a credential value out. That has to be a finding, doesn't it?**

It isn't. REVIEW.md in anthropics/anthropic-cli lists a credential value printed by `ant auth print-credentials` among the things reviewers should not report. Three other patterns you may meet in the `ant` CLI's auth code are on the same list. One is a flag read on the command that declares it, such as `--workspace-id` on `ant auth login`. Another is `net/http` requests to the OAuth token endpoint through `config.NewTokenHTTPClient()`. The third is `os.Exit` after a failed credential step in `getDefaultRequestOptions`, a function whose signature has no error to return.